Priya maintains an inventory system and needs to restructure how product records are stored. The record type appears in dozens of files, and she worries that one missed reference will pass review and break something weeks later.

Anthropic's article "What are the key benefits of transitioning to agentic coding for software development?" names this kind of job as a strength of Claude Code, its agentic coding tool. The article says Claude Code particularly shines at keeping large changes consistent. For a data model refactor touching dozens of files, it says Claude Code ensures four things: every reference updates correctly, all type definitions align, database migrations handle edge cases, and tests cover the new structure. According to the article, this systematic approach catches subtle issues that might slip past initial review but cause production problems later, which is the failure Priya fears.